The application form for Anthropic's AI for Science Program is how researchers ask for the program's free API credits. It is completed online as a Google Form titled "Application Form - Anthropic's AI for Science Program," and it collects details about the applicant's team and research project. Researchers who are applying generative AI to scientific research are the intended applicants, and they might qualify for credits once Anthropic has evaluated what they submit.